Example standardization, rewriting and prefill addition are three of the methods the Anthropic Console prompt improver uses, as Anthropic described it on October 14, 2024. Example standardization converts examples into a consistent XML format for clarity and processing. Rewriting clarifies the prompt's structure and corrects minor grammatical or spelling issues. Prefill addition prefills the Assistant message in order to direct Claude's actions and enforce output formats.